**I'm new to this. Our GitHub address ends in .ghe.com. Does that mean we're on GitHub Enterprise Server, and will Code Review for Claude Code work for us?**

A `.ghe.com` address means you're on GitHub Enterprise Cloud with data residency, which is a different product from self-hosted GitHub Enterprise Server (GHES). Code Review, the Claude Code feature that posts findings as inline comments on pull requests, supports both of them.

The two are easy to confuse because they share a setup path. For GitHub Enterprise Cloud with data residency, an Owner goes through the GitHub Enterprise Server admin setup and supplies the `ghe.com` hostname. Your Claude organization needs a Team or Enterprise plan, and Code Review isn't available if zero data retention is enabled.